**When is it worth putting actual code in a skill instead of just instructions?**

A good sign is that the same code would otherwise be rewritten every time. The skill-creator skill in Anthropic's financial-services repository shows this with an example `pdf-editor` skill that handles queries like "Help me rotate this PDF." Analyzing that request shows that rotating a PDF requires re-writing the same code each time, so a `scripts/rotate_pdf.py` script would be helpful to store in the skill. The `scripts/` folder is the optional part of a skill that holds executable code, such as Python or Bash, alongside the required SKILL.md file.